"Settlement-communication framing" is a field in the triage template of the `/demand-received` skill, from the litigation-legal plugin in Anthropic's claude-for-legal repository. It classifies an inbound demand letter with one of four values: labeled, substantively, neither or ambiguous. A note beside the field says that protection turns on conduct and context rather than the label, and an `[SME VERIFY]` flag calls for verifying the point against the forum's applicable rule.